**What kind of machine is a Managed Agents cloud sandbox? I develop on an ARM laptop and want to know what will differ.**

The architecture is the first difference: cloud sandboxes in Claude Managed Agents (beta) are x86_64 (amd64). The full specification for `cloud` environments is:

| Property | Value |
| --- | --- |
| Operating system | Ubuntu 24.04 LTS |
| Architecture | x86_64 (amd64) |
| Memory | Up to 8 GB |
| Disk space | Up to 10 GB |
| Network | `unrestricted` or `limited` |

Memory and disk are upper limits, so size the agent's workload to fit within 8 GB of memory and 10 GB of disk. The network mode is set on each environment, which lets two environments use different modes. Self-hosted sandboxes don't follow this table, because they run on your infrastructure.